Setting only `audience` is not enough to define which incoming JWTs (JSON Web Tokens) qualify under a federation rule in the Claude API. A wildcard-only `subject_prefix` such as `*` falls short as well. One or more of three fields is required: `claims`, `condition`, or a `subject_prefix` holding something other than a wildcard-only value. This requirement applies to the `FederationRuleMatch` object.